**Is a Claude Tag Bundle strictly a per-channel thing, or can it go on an entire Slack workspace? And how is that link stored?**

Either level works. A Bundle can be attached to a Slack channel or to a Slack workspace, and the record of that attachment is called a Bundle target. In the Claude Tag API, a beta for Claude Enterprise organizations only, its type is `beta_claude_tag_bundle_target` on `beta/organization/claude_tag/bundles/targets`.

Every target is a one-to-one pairing: one Bundle with one channel, or one Bundle with one workspace. A Bundle attached to three channels is therefore recorded in three targets. You'll never see two targets for the same pair, because a Bundle is attached to a given channel or workspace at most once.